When mute and unmute calls fail in a Windows app built on the Zoom Video SDK, the cause is timing: the app attempted audio control while audio was not yet connected. That diagnosis comes from the common-issues guide shipped with the partner-built Zoom plugin in the anthropics/knowledge-work-plugins repository. Its remedy is to hold off until the connection exists, which the app confirms with the test below, placed in its override of `onUserAudioStatusChanged`.

```cpp
if (user->getAudioStatus().isAudioConnected) {
    // Now safe to mute/unmute
}
```